An administrator building a locked-down Claude Code setup adds `EndConversation` to a deny rule and passes it to `--disallowedTools`. The tool is still there, and his PreToolUse hook never fires for it.

EndConversation, the tool that ends the current session, is exempt from these controls on purpose. It never asks for permission, and PreToolUse hooks, which run before tool calls, are skipped for it. As long as any other tool remains, deny and ask rules that name `EndConversation` do nothing, and neither `--disallowedTools` nor a `--tools` list removes it.

The reasoning has two parts. The tool only ends the conversation and never reads or modifies files or data. And a safeguard like this works only if the session it covers cannot switch it off.